**`BetaFilePolicy`, `file_upload`, and remote browsers**

A `BetaFilePolicy`, part of the beta browser toolset in the Claude Python and TypeScript SDKs, vets each upload's paths and document IDs and determines whether Claude sees a download's path. It matters for a remote browser, one that shares no filesystem with the SDK process, because the SDK cannot detect that a browser is remote. Keep `file_upload` off in that case unless your driver has its own `BetaFilePolicy` that checks upload paths where the browser runs. The remote browser should also refuse downloads unless its own host has the setup that confines downloads.